The `sub` claim in a Google-signed identity token holds the opaque numeric unique ID of the Google service account that the token was issued for. When a Google Cloud workload reaches the Claude API through Workload Identity Federation (WIF), which exchanges that token for a short-lived Claude API access token, this ID has no stable prefix to match on. A value looks like `104892101234567890123`. This command prints it for a given account:

```bash
gcloud iam service-accounts describe inference-worker@my-project.iam.gserviceaccount.com --format='value(uniqueId)'
```